A homework-helper app in Python runs its own tool loop on the Claude Messages API. To keep history tidy, the developer saves only the text of each reply and then sends back the calculator's output. The history now has answers with no record of the requests behind them.

When Claude calls a tool, the request is a `tool_use` block inside the response content, and saving only text drops it. A manual agentic loop must append the full `response.content` of each turn it continues from:

```python
messages.append({"role": "assistant", "content": response.content})
```

Those are the turns whose `stop_reason` is `tool_use` or `pause_turn`, plus `compaction` if `pause_after_compaction` is set. The other half of the rule concerns results: each `tool_result` must include the `tool_use_id` that matches its call. If Claude requests two calculations in one turn, each result carries the ID of its own call.